Next Steps closes the ELA teacher plan of the `k12-lesson-differentiation` skill and routes students by exit ticket result. "Got it", meaning the exit ticket passes, connects to the forward standard or the upcoming lesson. "Almost there" receives a targeted small-group or conferring move aimed at the specific gap. "Needs re-teaching" receives a specific reteach strategy, or a Tier 2/3 flag if the gap is persistent.